**Claude apps gateway sign-in in Claude Code 2.1.275**

Claude apps gateway sign-in gained an account confirmation step in Claude Code 2.1.275. When the gateway names the signed-in account, the user confirms that account before Claude Code saves the credential, and the `/status` command then shows it. The same release updated `/logout` for gateway sign-ins: on gateways that advertise token revocation, logging out also ends the session on the gateway.

```
/status
/logout
```